**Q: If I register our own cloud bucket with the Claude API, it gets verified during that same request, doesn't it?**

It doesn't. The Create External Storage endpoint in the Claude API registers a bucket in your organization's own cloud account, but the resulting External Storage is saved with the status `pending_configuration`. Verification happens later, when the storage is activated.

```
POST /v1/organizations/external_storage
```

So registering and verifying are separate requests. After the create call, the separate Activate External Storage endpoint, `POST /v1/organizations/external_storage/{external_storage_id}/activate`, is what verifies pending External Storage and makes it available.